A freelance UX researcher has installed the Zoom plugin from anthropics/knowledge-work-plugins and holds a valid Zoom access token, but she does not know where to put it so that Claude can reach her whiteboards.

The plugin's bundled Whiteboard MCP connector expects its token in an environment variable named `ZOOM_WHITEBOARD_MCP_ACCESS_TOKEN`. The plugin's README says to export bearer tokens before using the bundled MCP servers, and shows this line for the whiteboard one:

```bash
export ZOOM_WHITEBOARD_MCP_ACCESS_TOKEN="your_zoom_user_oauth_access_token"
```

The name matters because the README lists three variables, the other two being `ZOOM_MCP_ACCESS_TOKEN` and `ZOOM_DOCS_MCP_ACCESS_TOKEN`. The value she supplies is a Zoom user OAuth access token, which the plugin's `zoom-mcp/whiteboard` skill describes as the verified path for `list_whiteboards` and `get_a_whiteboard` when it has Whiteboard scopes.